# Migration note: moving a Claude vision workload to Amazon Bedrock

An application that sends contract PDFs and photographed receipts works on the first-party Claude API. These image rules need review before it runs on Amazon Bedrock.

**Image source.** Amazon Bedrock accepts only base64-encoded images, so URL sources and Files API `file_id` sources must be converted.

**File size.** The per-image cap drops by half. The Claude API allows 10 MB, measured base64-encoded, and Amazon Bedrock allows 5 MB, also base64-encoded. For comparison, Claude Models on Google Cloud (Google managed) allows 10 MB base64-encoded, and claude.ai allows 10 MB.

**The 20-image threshold.** An image can normally measure up to 8000x8000 px. Once an API request holds more than 20 images, a tighter dimension limit applies to all of them, and any image above it triggers an `invalid_request_error`. The message mentions "many-image requests" and gives the current limit in pixels.

**What is counted.** On every platform the tally covers each `image` block: new ones, ones resent from earlier turns, and ones nested in `tool_result` content, such as computer use screenshots. Amazon Bedrock and Claude Models on Google Cloud (Google managed) add document blocks, including PDFs. A request with 18 receipt photos and 4 PDFs therefore totals 22 on Amazon Bedrock and crosses the threshold.

**Portable fix.** Either of two rules is safe on all platforms:

1. Shrink every image until both width and height are 3,000 px or less.
2. Cap each request at 20 blocks, counting images and documents together.